At the last meeting, Marcus promised a client that his team would send over some paperwork. The meeting notes record the promise, but he can't remember whether anyone followed through, and he sees the client tomorrow. He runs `/pre-meeting`, a skill in Anthropic's Claude for Financial Advisors plugin, and reads the part of the prep doc titled Since We Last Met. It lists notable correspondence and the open action items from the last meeting, each with assignee and status.

The paperwork shows as "unknown — pending CRM". The skill tells Claude to use that status unless the task list in the CRM (the firm's client relationship system) confirms that the item is done. Claude is never to infer "done" from meeting notes that don't report completion, so Marcus knows the item still needs checking.